**Self-test: three short exercises on Claude Managed Agents in Java**

Each exercise assumes a `client` from `AnthropicOkHttpClient.fromEnv()`, a stored `agent` (the reusable, versioned configuration) and a `session` started from it. The calls sit in the Java SDK's beta namespace, `client.beta()`.

**Exercise 1.** Write the code that archives the agent and prints when the archiving happened.

*Answer.* A single call with the agent ID does the archiving. The method `archivedAt()` on the result returns an optional value, which has to be unwrapped to reach the timestamp:

```java
var archived = client.beta().agents().archive(agent.id());
System.out.println("Archived at: " + archived.archivedAt().orElseThrow());
```

**Exercise 2.** A teammate writes in the wiki: "Calling `update` creates a new agent version." Make the sentence precise.

*Answer.* "An update that changes the agent creates a new version." The condition is the change itself. An update that gives the agent a different system prompt meets it.

**Exercise 3.** Here `params` is an `EventSendParams` holding a user message. Explain why the early events of the run may not show up.

```java
client.beta().sessions().events().send(session.id(), params);
try (var stream = client.beta().sessions().events().streamStreaming(session.id())) {
    // read events
}
```

*Answer.* The SSE event stream is opened after the message has gone out. Anything that happened in the session between the send and the opening is absent from this stream, which delivers only events from its opening onward. The remedy is the stream-first order, with `send` moved inside the `try` block:

```java
try (var stream = client.beta().sessions().events().streamStreaming(session.id())) {
    client.beta().sessions().events().send(session.id(), params);
    // read events
}
```